A newsroom's fact-checking agent runs on a self-hosted Claude Managed Agents server installed some time ago with the `bedrock` provider. A newer Claude model has come out since, and the developer asks whether the server can know about it and how it forms the ID that Bedrock receives.

Two `bedrock`-only settings answer this. `inference.list_models` (`CMA_INFERENCE__LIST_MODELS`) defaults to `true` and has the server read Amazon Bedrock's lists of Claude models. With those lists, agents can use a model released after the server's own release.

`inference.model_id_prefix` (`CMA_INFERENCE__MODEL_ID_PREFIX`) is the text that the server puts before each model ID. Its default is `us.anthropic.`. When `inference.api`, the setting that picks the Bedrock API, is `messages`, the default becomes `anthropic.` instead. The newsroom uses the default `invoke_model` API, so these values are already in effect:

```yaml
inference:
  list_models: true
  model_id_prefix: "us.anthropic."
```